**Running managed-agent sessions on Vercel**

A developer who wants Anthropic managed-agent sessions to execute inside Vercel Sandboxes has a working example to start from. The example gives every session a Sandbox of its own, and a webhook is what sets the work in motion. It is the Vercel variant of the self-hosted sandboxes demos, found at `managed-agents/self-hosted-sandboxes/vercel/` in the anthropics/claude-quickstarts repository on GitHub.